People who missed an incident get a single screen to read afterward: the events, their impact, a timeline, the cause, the fix, follow-ups and one chart. Normally it becomes the final pinned post in the Slack incident channel, and later edits go into that same post. If write-ups are kept in the team's doc tool or in the person's own copy, Claude posts just a link and pins nothing. A person does the editing and publishing. The skill that drafts it is `incident-postmortem` in Anthropic's claude-tag-oncall plugin.